**How do I get the exact scratchpad path, including from a hook?**

*I've written a few Claude Code hooks and want one to look at the files Claude drops in its scratchpad. Do I have to build the path from the temp directory myself?*

You don't need to construct it. Hooks, the scripts Claude Code runs at specific points in a session, receive the current session's scratchpad path in the `scratchpad_dir` field, so your script can read it from there.

When you're working interactively and just want to know where the files are, ask Claude for the exact path. The scratchpad is the per-session directory where Claude keeps intermediate results, helper scripts, and drafts, and it lives inside Claude Code's temp directory. Keep in mind that some sessions have no scratchpad, such as ones signed in with an API key.